The tuning loop for a bike-share support bot writes a single `train_score` per variant into `summary.json`, with no breakdown by case. To get it into the report, the developer is thinking of pasting the same value onto every example row, which would make each case look as though it had been graded on it.

The hillclimb state schema (v2), the JSON format that Claude Platform's eval report is rendered from, has a proper home for such numbers: `variants[].metrics`. The field exists for variant-level values that never occur in any example's `scores`, and a `train_score` pulled from `summary.json` is the typical case. The adapter, the code that builds the state, copies the number into that variant's `metrics`.

One condition applies. If `train_score` also shows up per row, the renderer ignores the variant-level value, so the rows must stay free of it.